**Teaching Claude Code the house vocabulary**

A data analyst at a logistics company keeps explaining to Claude Code how her team names columns and what terms like "dwell time" mean in their warehouse data. She has no procedure to run. She wants that background applied to whatever query she is working on.

This calls for a Claude Code skill with reference content. A skill is a `SKILL.md` file with YAML frontmatter and Markdown instructions, and reference content is the type that adds knowledge Claude applies to the current work: conventions, patterns, style guides and domain knowledge. Her naming rules are conventions and her glossary is domain knowledge.

Reference content runs inline, so Claude can use it alongside the conversation context, including the query they have been discussing. She writes the rules and terms in the Markdown body and adds a `description` so Claude knows when to use the skill.